An IT administrator at a research institute gets several tickets in one week. Scientists report that Claude finishes their analyses, but the charts and tables appear as empty panels or refuse to open. One of them adds that everything displays properly from home.

That pattern points to a blocked domain. Claude shows previews through `*.claudeusercontent.com`, so when a figure, table or other preview in Claude Science (beta) stays blank or won't open, the network, a VPN or security software may be blocking that address.

The fix on the institute's side is for the IT team to allow `*.claudeusercontent.com`. Since any of the three can be responsible, the administrator checks the network, the VPN and the security software. Until the domain is allowed, a scientist can try another network.